**Steering away from deletion toward an archive**

A wedding photographer, Ilse, uses a Claude agent to free up space in old project folders. She never wants files removed, but she would be happy to have them compressed. A bare refusal tells the agent nothing about that preference.

Her developer can suggest an alternative from the Claude Agent SDK's approval callback, `can_use_tool` in Python. The callback denies the call and puts guidance in the deny message. Claude reads that message and decides how to proceed based on the feedback.

```python
async def can_use_tool(tool_name, input_data, context):
    if tool_name == "Bash" and input_data.get("command", "").startswith("rm "):
        return PermissionResultDeny(
            message="User doesn't want to delete files. They asked if you could compress them into an archive instead."
        )
    if not await ask_user(f"Allow {tool_name}?"):
        return PermissionResultDeny(message="User declined")
    return PermissionResultAllow(updated_input=input_data)
```

`ask_user` stands in for the application's prompt UI. A TypeScript `canUseTool` callback returns the same text in `{ behavior: "deny", message }`.